MCP connector traffic in Claude Managed Agents (beta) starts on Anthropic's side: the connector is what dials out to a Model Context Protocol (MCP) server. A server is therefore usable through the connector only if it exposes an HTTP endpoint that Anthropic can reach, either directly or through an MCP tunnel. A server that answers only inside your own network, with no tunnel, fails that condition. For that case, make your self-hosted sandbox worker the MCP client and declare the server's tools on the agent as custom tools, which are tools your own code runs.